A C# developer adding a Claude hint system to a puzzle game copies a colleague's Python notes on dropping mismatched reasoning after compaction, then can't find `block_binding` anywhere in the SDK.

The fields exist, but each Claude SDK spells them in its language's style:

| Python | Java, PHP | C#, Go |
| --- | --- | --- |
| `block_binding` | `blockBinding` | `BlockBinding` |
| `prefix_mismatch_behavior` | `prefixMismatchBehavior` | `PrefixMismatchBehavior` |
| `input_transformations` | `inputTransformations` | `InputTransformations` |

In C#, the developer sets `PrefixMismatchBehavior` inside `BlockBinding` to decide what happens to a thinking block that no longer matches the conversation that produced it: `"error"` returns a 400, and `"drop_block"` lets the request succeed. Dropped blocks show up in the response's `InputTransformations`. The setting is in beta and needs the `thinking-binding-controls-2026-08-01` header in addition to `compact-2026-09-04`. On Claude Sonnet 5.5 and Claude Haiku 5.5, it works only with adaptive thinking.